A developer at a logistics company keeps the internal training dashboard current by asking employees to paste screenshots of the Claude courses they signed up for. The spreadsheet behind it is always a week stale.

The Admin API on Claude Platform can supply this data directly. Claude Academy enrollments, each a record of one member in one course, are read with this request:

```
GET /v1/organizations/academy/enrollments
```

Every parameter is optional, so the bare request works as a first test. It needs an Enterprise Admin API key with the `read:academy` scope, from a Claude Enterprise organization. The list covers current members only, and only those enrollments that count toward the organization. A course that counts toward an employee's personal account is outside the list, which can explain a screenshot with no matching record on the dashboard.